**Q: I assumed a `permission_policy` in the Anthropic Terraform provider's agent resource has just two settings, always allow and always ask. Is that the full list?**

No, there are three. In the `anthropic_beta_agent` resource, a `permission_policy` block controls whether tool calls are auto-approved or require confirmation, and it has three optional nested attributes: `always_allow`, `always_ask` and `auto`. Each is a nested attribute with no fields of its own, not a string value:

```terraform
permission_policy = { auto = {} }
```

You will find the same three options on the `write` tool's config (`tools.agent_toolset_20260401.configs.write`), on the toolset-wide defaults (`tools.agent_toolset_20260401.default_config`) and on custom tools (`tools.custom`).